Priya maintains a webinar portal that other teams deploy on their own servers. She wants the app itself to flag a misconfigured server instead of silently showing low-quality video. The Zoom plugin's SharedArrayBuffer guide shows checks to run before initializing the Zoom SDK:

```javascript
// Before initializing Zoom SDK
if (typeof SharedArrayBuffer !== 'function') {
  console.warn('SharedArrayBuffer not available. HD features will be limited.');
  console.warn('Enable COOP/COEP headers on your server.');
}

// Check isolation status
if (!window.crossOriginIsolated) {
  console.warn('Page is not cross-origin isolated.');
}
```

When SharedArrayBuffer, the shared-memory web API, is missing, the app warns that HD features will be limited and that the server should send COOP/COEP headers (`Cross-Origin-Opener-Policy` and `Cross-Origin-Embedder-Policy`). A separate warning appears when the page is not cross-origin isolated. The Zoom Meeting SDK Web still works without SharedArrayBuffer, but with limited features.